**Managing Claude Code and Claude for Excel, PowerPoint, Word, and Outlook**

Admins can now manage Claude Code and Claude for Excel, PowerPoint, Word, and Outlook in the same place where they manage Claude Desktop. The option is in beta, according to Anthropic, and it is for admins who handle Claude Desktop through that tool. The place that brings these products together is the Enterprise Admin Console.